**Budgeting tokens for a more talkative coding agent**

When estimating output for a Claude Opus 5.6 coding agent that explains itself, one measured figure is useful: output tokens rose by about 10 percent in Anthropic's tests. In exchange, the model reliably told the user its plan before calling tools. Those results belong to the progress-update prompt, a system prompt addition that requests a brief plan at the outset and short updates on major new work, changed plans, or slow launches.